Developers who need to display participant video in a web app built on the Zoom Video SDK for Web can follow a guide organized around one method, `attachVideo()`. That guide describes itself as a "Complete guide to rendering video using `attachVideo()` in the Zoom Video SDK for Web." It belongs to the `video-sdk` skill of the Zoom plugin, a partner-built Claude plugin kept under `partner-built/zoom-plugin` in the `anthropics/knowledge-work-plugins` GitHub repository.

```javascript
const videoElement = await stream.attachVideo(
  currentUser.userId,
  VideoQuality.Video_360P
);
```